**From Hours to Decades: Time Spans Cited on Office Hours with Boris Cherny**

Episodes of the claude.com series Office Hours with Boris Cherny often measure change in time. These spans, ordered from shortest to longest, are as the guests or their episodes report them.

- **An hour or two.** At Spotify, an employee can describe an idea and have Claude build a working prototype in this time, according to the episode with Chief Architect and VP of Engineering Niklas Gustavsson.
- **A month or two.** Salesforce President and CTO Muralidhar Krishnaprasad said this was how soon the company could clearly see output double. Quality was higher, he said, and bugs and issues did not double.
- **Months instead of a year.** Salesforce reached 80 to 90% API coverage across its decades-old products on this schedule, according to the episode featuring Krishnaprasad and Distinguished Architect Richard Pack.
- **Six months.** One Stripe engineer merged 600 AI-written pull requests over this period, with a single revert. CEO Patrick Collison, who described the case, said Stripe operates with five and a half nines of reliability while wanting to develop and launch products and features extremely quickly. He expects AI to raise the quality of Stripe's code.
- **10 years.** Uber spent this long building infrastructure based on human volume, CTO Praveen Neppalli Naga said. He warned that it will not scale for the volume of agent diffs, meaning code changes from agents, that is going to follow.
- **30 years.** Gustavsson has done this type of work for that long. He said he found himself no longer using an IDE (integrated development environment), a change in his way of working that he had not seen in all that time.